**How do I pull just the settings block out of a `.local.md` file in a bash hook, without the dashes?**

The hook example in plugin-dev's plugin-settings skill does it with one `sed` command, storing the result in a variable:

```bash
FRONTMATTER=$(sed -n '/^---$/,/^---$/{ /^---$/d; p; }' ".claude/my-plugin.local.md")
```

The settings block is the YAML frontmatter, the lines enclosed by `---` markers at the top of a Claude Code plugin settings file. The command selects the range between lines that are exactly `---`, deletes the marker lines themselves and prints what remains. For the skill's basic template, `FRONTMATTER` ends up holding `enabled: true` and `mode: standard`, ready for the hook to pick out individual values.